**We haven't picked a chat UI library yet. Can I run a few real apps on Managed Agents and compare?**

You can. The GitHub repository `anthropics/claude-quickstarts` contains three complete, runnable applications that put Claude Managed Agents (beta) behind a chat interface, one per framework:

- `managed-agents/chat-sdk` uses Vercel's Chat SDK for a research analyst in a browser chat.
- `managed-agents/assistant-ui` builds a spreadsheet analyst from assistant-ui primitives.
- `managed-agents/copilot-kit-ag-ui` is a personal finance assistant in a CopilotKit chat, connected through the AG-UI adapter.

All three share one architecture: the framework renders the chat, and a managed session runs the agent loop server-side.